**`session.status_running` as it appears in the SSE stream**

`session.status_running` is an event type in Claude Managed Agents (beta `managed-agents-2026-04-01`), and its streamed form shows how the server-sent events (SSE) stream at `/v1/sessions/$SESSION_ID/events/stream` labels events:

```
event: session.status_running
data: {"type":"session.status_running","id":"sevt_...","processed_at":"..."}
```

The type is written twice, once on the `event:` line and once as `type` in the JSON on the `data:` line. Other streamed events, such as `agent.message` and `session.status_idle`, repeat their type in the same two places.